For the exact shape of a refusal in a Claude Managed Agents session, look among the beta session event definitions in the Claude API reference, at `beta/sessions/events`. Two entries there apply. The refusal itself is defined as `beta_managed_agents_session_refusal`, and its stop details are defined as `beta_managed_agents_session_refusal_stop_details`. Consult them when writing code that handles a turn ended by a safety classifier's decline.